# Troubleshooting: a long Claude Code session loses its way

Long Claude Code sessions with little supervision can go wrong in a few distinct ways. Each symptom below is paired with the Claude Code feature that addresses it.

**Symptom: the summary left out something important.**
Compaction produces summaries during a long session, and it can be directed. Give it direction so that the summary keeps what matters for the work still ahead.

**Symptom: Claude took an approach you do not want.**
The rewind menu is the tool for this situation. Use it to course-correct the session.

**Symptom: the work spread beyond what you intended.**
This is a scoping problem. Plan mode is how work gets scoped in Claude Code, so use it to settle what the task includes.

**Symptom: a rule that must always hold was skipped.**
Move the rule into a hook. Hooks are Claude Code's means of enforcing non-negotiable rules, the ones that cannot be skipped.

**Symptom: a turn ended and you cannot tell whether the tests pass.**
Hooks help here as well, because they can gate turns on real test results.

The first three remedies (directed compaction, the rewind menu and plan mode) are steering tools for a long session. The last two rely on hooks, which serve once as configuration for mandatory rules and once as verification against actual test outcomes. The Claude Academy course Claude Code in Action teaches all five.